**Side effects to check when an MCP client adds `offline_access`**

Unexpected authorization prompts and interference with other scope-handling logic are two side effects that a Model Context Protocol (MCP) client should rule out when it appends `offline_access` to the scopes obtained from the resource server. The client adds that scope to ask the Authorization Server for a refresh token. SEP-2207 (OIDC-Flavored Refresh Token Guidance, created 2026-02-04) discusses this under the name scope injection, one of its security considerations.